**Tool reference: the Abacum plugin for Claude**

The Claude marketplace page for the Abacum business planning plugin names 24 tools, each beginning with the prefix `abacum_`. The page gives them as one list of names. The groups below sort those names by subject.

| Group | Count | Tools |
|---|---|---|
| Data and query | 7 | `abacum_describe_data`, `abacum_execute_sql`, `abacum_search`, `abacum_list_tables`, `abacum_unload_tables`, `abacum_get_datasets`, `abacum_describe_dataset` |
| Planning and analysis | 5 | `abacum_get_models`, `abacum_get_model_logic`, `abacum_get_scenarios`, `abacum_get_variables`, `abacum_get_variance_analysis` |
| Spaces | 3 | `abacum_list_spaces`, `abacum_list_space_tables`, `abacum_get_space_table` |
| Input tables and edits | 7 | `abacum_find_input_tables`, `abacum_describe_input_table`, `abacum_read_input_table_rows`, `abacum_preview_input_table_edits`, `abacum_apply_input_table_edits`, `abacum_edit_input_table_values`, `abacum_preview_version_edits` |
| Skills | 2 | `abacum_list_skills`, `abacum_load_skill` |

Several patterns in the names help in telling similar tools apart. Two tools carry the word "preview": one is for input table edits and the other is for version edits. Input table edits also have an "apply" tool, `abacum_apply_input_table_edits`, and there is a separately named `abacum_edit_input_table_values`.

The verb "describe" appears three times, in `abacum_describe_data`, `abacum_describe_dataset` and `abacum_describe_input_table`. The verb "list" appears four times, for tables, spaces, space tables and skills. Among the space tools, two are "list" tools and one, `abacum_get_space_table`, is a "get" tool in the singular.

Skills form the smallest group, with only the pair `abacum_list_skills` and `abacum_load_skill`. SQL is named in a single tool, `abacum_execute_sql`. The five groups add up to the full 24: seven, five, three, seven and two.